In a museum's exhibit guide app, one helper function builds Claude's instructions and the exhibit catalogue as a single long string. The developer wants cheaper repeated requests and expects to rewrite that helper to produce structured pieces.

No rewrite is needed with automatic caching, the form of Claude API prompt caching that is switched on by a top-level `cache_control` argument. Prompt caching stores large context to reduce costs. Because the setting sits on the request itself, where it caches the last cacheable block, `system` can remain a plain string. A list of text blocks is the shape used in manual caching, where `cache_control` goes on a particular block. The Python SDK call gains one line:

```python
import anthropic

client = anthropic.Anthropic()
response = client.messages.create(
    model="claude-opus-5-6",
    max_tokens=16000,
    cache_control={"type": "ephemeral"},
    system="You are an expert on this large document...",
    messages=[{"role": "user", "content": "Summarize the key points"}]
)
```